**Q: What's the exact package name for the Claude PHP library? I assumed it would match the repo name.**

The two names differ, which makes them easy to mix up. The Anthropic SDK for PHP is published on Packagist as `anthropic-ai/sdk`, and that is the name you give Composer. Its source code lives in the repository `anthropics/anthropic-sdk-php`. The package vendor is `anthropic-ai`, while the repository owner is `anthropics`.

Use the Packagist name when you add the library to a PHP project:

```sh
composer require "anthropic-ai/sdk:^1.25.0"
```

Use `anthropics/anthropic-sdk-php` when you want to read the code of the SDK, which gives PHP applications access to the Claude API.